**Q: Planning an OpenTelemetry collector for traces from Claude Platform on AWS. Can I pin its ingress rule to Anthropic's fixed ranges?**

That rule would miss the traffic. Anthropic publishes two outbound ranges that it connects from, `160.79.104.0/21` and `153.61.208.0/20`, but OpenTelemetry trace deliveries on Claude Platform on AWS don't originate there. They come from other addresses, and those addresses can change.

Traces aren't the only exception. Some calls on Claude Platform on AWS, and on some other clouds and regions, also come from addresses that Anthropic doesn't list and that can change as well. An allowlist holding only the two published ranges won't match those requests.